**Writing per-user config through Microsoft Graph**

Configuration for individual users of the Claude Office add-in can be written via Microsoft Graph extension attributes. Anthropic's admin tooling for direct cloud setup of the add-in, the plugin `claude-for-msft-365-install` in the `anthropics/financial-services` repository, has a dedicated slash command for this task. The command that writes the per-user config is `/claude-for-msft-365-install:update-user-attrs`.